**Download Plugin Version Archive (Claude API)**

Download Plugin Version Archive returns the `.zip` archive of one version of a Plugin, exactly as it is stored. The Plugin and the version are both named in the path. When the Plugin comes from a member's personal plugin marketplace, the download can be recorded on the Compliance API activity feed.

```
GET /v1/organizations/plugins/{plugin_id}/versions/{version}/content
```